To approve an approach before Claude edits any file in a Claude Code cloud session, choose Plan. To let Claude make most file edits and run most shell commands without asking you, choose Accept edits. The third choice, Auto, is listed unless your organization has turned off auto mode. Cloud sessions have no Manual mode and no Bypass permissions mode. At claude.ai/code, all three choices are reached by opening the input box's **+** menu and selecting **Permission mode**.